**Which Claude Code features need an Owner on Team and Enterprise**

On a Team or Enterprise plan, two Claude Code features have the status Owner-enabled, which leaves the decision to enable them with an Owner. They are computer use in the CLI and Remote Control. Subscribers on Pro, Max, or Ultra who sign in with their claude.ai account have both without that condition. For Enterprise there is one more thing to check, as the HIPAA configuration switches some plan features off wherever it is applied.